**How can I get one user list across all of our Claude organizations?** *We have several, some for chat and some for API work, and I'd rather not query them separately.*

If they belong to one Claude Enterprise tenant, use a Compliance Access Key that covers the parent organization and has the relevant scope. A tenant has a single parent organization, the top-level container that centralizes identity. Two kinds of organizations link to it: claude.ai organizations, where users chat and store content, and Claude Console organizations, where users manage Claude API workloads.

With such a key, the Compliance API directory endpoints return organizations, users, roles, and groups from every linked organization of either kind. The content endpoints are narrower and serve Claude Enterprise data only.